Aisha wrote the token script for her game studio and set its timeout to five minutes. Starting a session works, yet when a token dies partway through a conversation, her 30-second refresh call never completes.

Her script is a credential helper for Claude Desktop on 3P, an executable that prints an inference token. Claude Desktop sets the environment variable `CLAUDE_HELPER_CONTEXT` on each run. When the value is `mid-session-refresh`, the app is re-running the helper to recover a session mid-turn, and it caps the timeout at 20 seconds regardless of a larger `inferenceCredentialHelperTimeoutSec`. The cap keeps a slow helper from stalling the turn the user is waiting on.

Aisha needs a silent path, such as a cached token or a refresh-token grant, that finishes comfortably inside those 20 seconds, and that exits non-zero rather than waiting for user input when it fails.